Client-generated task IDs, as designed in the Model Context Protocol (MCP) proposal SEP-1686 (created 2025-10-20), have idempotent task creation as their primary benefit. A task-augmented request is an ordinary request, such as a tool call, that carries task metadata. If that request times out, or the connection drops before a response arrives, the client can send it again without creating a second task. The server checks that each task ID is unique and answers a duplicate with an error, which tells the client the task already exists. SEP-1686 is a historical record of the experimental tasks feature in the `2025-11-25` specification.